Mei maintains a plugin catalog for her game studio and shares it as a direct link to the JSON file. Two bug reports arrive on the same morning. A new hire can't install a plugin, and a veteran says a plugin he already had stopped loading.

Both reports trace to one problem in her Claude Code marketplace: it is URL-based, and the entries use relative `source` paths such as `./plugins/my-plugin`. Claude Code downloads only `marketplace.json` from such a URL, so those paths lead nowhere. The message depends on the stage:

- An install fails with `its marketplace entry path does not stay inside the marketplace directory`.
- A plugin that is already installed fails to load with `Plugin source path refused`.

Mei can switch each entry to a fetchable source such as a GitHub repository, or move the marketplace into a git repository that users add by its URL.